# Choosing between `--bg` and `-p` in Claude Code

The Claude Code CLI has two flags for handing `claude` a task from the shell, and a single invocation can use only one of them.

| You want to | Command |
| :- | :- |
| Start a background session and attach to it later with `claude agents` | `claude --bg "<task>"` |
| Run the prompt non-interactively and print the result | `claude -p "<task>"` |

**Why the two can't be mixed.** `--print` (short form `-p`) never starts the interactive session that `claude agents` attaches to. A job started with both flags would have nothing to attach to. Claude Code v2.1.198 and later report the combination:

```text
--bg and --print conflict: --print never starts the interactive session that `claude agents` attaches to, so the job would be unattachable. The prompt is the positional — drop --print: `claude --bg '<task>'`.
```

Versions before v2.1.198 gave no message and silently created a background job that could never be attached to.

**If you choose the background session.** You don't need `-p` to deliver the prompt. `--bg` takes the prompt as its positional argument, so `claude --bg "<task>"` is already complete. Write the flag first, ahead of other options:

```bash
claude --bg --name nightly-audit "<task>"
```

Position matters because Claude Code refuses to guess. When `--bg` or `--background` sits where it could be either the background flag or text, the command starts nothing, exits with code 1, and prints a line that begins `Couldn't tell whether --bg is a flag or text here, so nothing was started.` The line names `--background` if that is the form you typed.

**If you choose printed output.** Remove `--bg` and keep `-p`. No background session is created.